A textile mill's pattern-description tool runs on Claude Platform with data written to a bucket in the mill's own AWS account. The developer sees no entries about Anthropic staff views and is about to note that the bucket is accounted for.

The note would overstate the result. The entries are `anthropic_access` events from Access Transparency, read through the Compliance API Activity Feed. On Claude Platform, Access Transparency currently keeps no record for data in customer-owned storage, the bring-your-own-storage option of Enterprise Frontier Safeguards. An empty result is therefore silent about that data.

For an Amazon S3 bucket, the separate record to consult is AWS CloudTrail in the mill's AWS account, which is where to look for Anthropic's calls to the bucket. Anthropic's systems write Sealed Safety Data there and read it back to run automated safety monitoring.